**`status` on a `tool_result` block (Claude Messages API)**

`status` is an optional field on a `tool_result` block, the content block that returns a tool's output and names the call through `tool_use_id`. It gives the state of the tool call after that result and takes one of three values: `"running"`, `"completed"` or `"failed"`. Both `completed` and `failed` end the call, and `failed` means the same as `is_error: true`. The value `running` keeps the call open and has extra conditions. `status` cannot be sent together with `is_error`.

```json
{"type": "tool_result", "tool_use_id": "toolu_01", "content": "Done", "status": "completed"}
```